**What type comes back when the default Java client streams?**

The client you get by default from the Anthropic Java SDK is synchronous. When that client streams a message from the Claude API, you declare the result as the resource of a `try (...)` statement, call `stream()` on it and loop over the chunks with `forEach`. The declared type is `StreamResponse<RawMessageStreamEvent>`, imported as `com.anthropic.core.http.StreamResponse` and returned by `createStreaming`.

```java
AnthropicClient client = AnthropicOkHttpClient.fromEnv();

// params is a MessageCreateParams
try (StreamResponse<RawMessageStreamEvent> streamResponse = client.messages().createStreaming(params)) {
    streamResponse.stream().forEach(chunk -> IO.println(chunk));
}
```